**Q: How do I DM one participant, kick someone, or hand over host in the Zoom Video SDK? And is there a way to send app commands that aren't chat?**

Three interfaces handle these, as listed in the Windows guide of the partner-built Zoom plugin in `anthropics/knowledge-work-plugins`. `IZoomVideoSDKChatHelper` (from `getChatHelper()`) sends to one person with `sendChatToUser(user, message)` or to everyone with `sendChatToAll(message)`. `IZoomVideoSDKUserHelper` (from `getUserHelper()`) manages participants through `removeUser(user)`, `makeHost(user)`, `makeManager(user)` and `changeName(user, name)`. Commands have their own object, the command channel `IZoomVideoSDKCmdChannel` (from `getCmdChannel()`), which offers `sendCommand(user, cmd)` for a single user and `sendCommandToAll(cmd)` for all of them. All three getters are on the root `IZoomVideoSDK`.